A developer building a bug-triage dashboard hands each new ticket to an agent and wants the dashboard to show progress while the agent works. Right now the page displays a spinner and nothing else.

Claude Managed Agents sessions publish their activity as a stream of server-sent events (SSE). In the Anthropic Python SDK, `client.beta.sessions.events.stream(session_id=session.id)` opens that stream. It is a context manager, so it goes in a `with` block, and the object it yields is iterated with a plain `for` loop. Each event has a `type`, and the dashboard branches on `event.type` to decide what to display.

```python
with client.beta.sessions.events.stream(session_id=session.id) as stream:
    for event in stream:
        if event.type == "agent.custom_tool_use":
            print(f"Custom tool call: {event.name}")
        elif event.type == "session.status_terminated":
            print("Session terminated")
            break
```

Here `client` is an `anthropic.Anthropic()` instance and `session` is an existing session.